An oversized MCP tool result is cut to roughly half its items, with at least one kept, and the caller is told how many items there were, how many remain, and to use `offset` or add filters to see more. Anthropic's mcp-builder skill shows this in its Node/TypeScript guide, intended only for existing v1 `@modelcontextprotocol/sdk` projects. The trigger is exceeding `CHARACTER_LIMIT` (25000 characters), and the cut is flagged through `truncated` and `truncation_message`.

```typescript
const truncatedData = data.slice(0, Math.max(1, data.length / 2));
response.data = truncatedData;
response.truncated = true;
response.truncation_message =
  `Response truncated from ${data.length} to ${truncatedData.length} items. ` +
  `Use 'offset' parameter or add filters to see more results.`;
```